The idle time reset for a paused agent on a self-hosted Claude Managed Agents server follows a fixed order. Wait until the agent's status is `paused`. As an administrator, send an update session request with no changes to each idle or `paused` session. Unpause the agent right afterward. Skipping the reset leaves any session that is past its idle limit liable to lose `/workspace` soon after the agent is unpaused.